**What a proposer does after a positive MCP authorization pitch**

Hearing that your Model Context Protocol (MCP) authorization problem deserves a solution and fits in MCP is the start of the work, not an acceptance; accepting proposals stays with Maintainers and Core Maintainers. You write it up as a SEP or an ext-auth pull request using the ordinary SEP process, and you secure sponsorship following the SEP guidelines. While the draft develops, you keep showing progress and demos on the Auth IG Call, the recurring meeting of the MCP Authorization Interest Group.